A marketing director asks the company's data assistant for "retention last quarter" and receives a query that runs but measures something other than what her team means by the word. The developer behind the assistant gave Claude the schema and nothing about the company. The Claude Cookbook guide "Text to SQL with Claude" (September 23, 2024) suggests adding business context to the prompts of a Text to SQL system, which converts natural-language questions into SQL.

Business context can cover how the data is used in the organization, the common types of analyses performed, and the important business metrics derived from the data. It is supplied in addition to the database schema and can help Claude generate better queries.

The developer writes out the team's definition of retention, lists the analyses that marketing runs most often, and places that text in the prompt next to the schema.